**Anatomy of the `messages` list when a Claude agent gets a reminder**

In a tool-calling loop built with the Claude Python SDK, each step adds entries to `messages` in a fixed order. This walkthrough follows one step in which a `read_file` tool was called and the agent has been quiet long enough to need a nudge.

```python
messages.append({"role": "assistant", "content": response.content})
# for each tool_use block:
results.append({
    "type": "tool_result",
    "tool_use_id": block.id,
    "content": FILES.get(path, f"File not found: {path}"),
    "is_error": path not in FILES,
})
if response.stop_reason != "tool_use":
    break
messages.append({"role": "user", "content": results})
messages.append({
    "role": "system",
    "content": REMINDER,
    "clear_at": "next_user_message",
})
```

**First, the assistant entry.** The whole `response.content` is stored.

**Second, one user entry.** It carries a `tool_result` for every `tool_use` block of the step, matched through `tool_use_id`. `FILES` maps paths to file contents, and a path missing from it yields "File not found: {path}" with `is_error` true. When `stop_reason` is anything but `"tool_use"`, the loop has already exited and this entry is never written.

**Third, the system entry.** It follows the tool results and is added only after several silent steps (the excerpt leaves out that check). `REMINDER` reads: "The user hasn't heard from you in a while: say in a few words what you're doing, then continue." The `clear_at` value makes the message turn-scoped, so the instruction lasts until the next user message. This is a beta that `client.beta.messages.create` enables through `mid-conversation-system-clear-at-2026-08-21`.

The list only grows. A reminder whose instruction has lapsed stays where it was, as do the assistant entries, so the prompt cache still matches and later thinking blocks stay valid.